**Data handling terms for Claude for Google Workspace**

Claude for Google Workspace (beta) sends content from the open file, your messages, and any attached files to Claude to generate a response. On Team and Enterprise plans, the organization's Commercial Terms and Data Processing Addendum govern this. On Pro, Max, and Ultra, the Consumer Terms and Privacy Policy apply. Anthropic does not use this content to train its models, and its use of data received from Google Workspace APIs adheres to the Google API Services User Data Policy, including the Limited Use requirements.